**Pull request: send tool results together and log calls per response**

*Scope:* a Python service that calls `claude-opus-5-6` through the Claude Messages API with a hand-written tool loop.

**Change 1: history shape.** A `tool_use` block is a tool call from Claude, and a `tool_result` block is our answer. After an assistant message with content `[tool_use_1, tool_use_2]`, the service used to add two user messages, one holding `[tool_result_1]` and one holding `[tool_result_2]`. That shape is wrong and reduces parallel tool use. The service now adds one message:

```json
{"role": "user", "content": [tool_result_1, tool_result_2]}
```

**Change 2: a metric.** `tool_call_messages` is the list of Message objects from `client.messages.create` that contain a `tool_use` block.

```python
total_tool_calls = sum(
    len([block for block in msg.content if block.type == "tool_use"])
    for msg in tool_call_messages
)
avg_tools_per_message = (
    total_tool_calls / len(tool_call_messages) if tool_call_messages else 0.0
)
```

Runs without any tool call report 0.0 and do not raise a division error. We look for a value above 1.0.

**Not changed: the request.** No flag is needed to enable the feature, since the Messages API has parallel tool use on by default. Reviewers should confirm that no request sets `disable_parallel_tool_use: true` inside `tool_choice`, because that is the off switch.

**Follow-up to discuss.** The SDK's tool runner could replace our loop. It handles the agentic loop, error wrapping and type safety automatically, which are jobs this service now does by hand.